**Q: My store is called "Demo Memory", with capitals and a space. What folder name will the agent actually see?**

It sees `/mnt/memory/demo-memory/`. Claude Managed Agents (beta) mounts every attached memory store as a directory under `/mnt/memory/` in the session's sandbox. The directory name is the display name converted to a filesystem-safe slug: letters are lowercased, and each run of non-alphanumeric characters becomes a single hyphen.

Don't rebuild that path in your own code. The session's memory-store resource returns the exact location in `mount_path` (`mountPath` in Java and PHP, `MountPath` in C# and Go), and you should read it from there. Amazon Bedrock differs, because its agent reaches a store through memory tools that the service runs, not through a mounted directory.